After opening a pull request with `/ship` in Claude Code, a mobile developer makes a small commit and types `git push`. Git asks for an upstream branch, and his habit is to reach for `git push -u`.

`/ship` doesn't set an upstream, so `git pull` and `git push` can both ask for one. The habitual fix has a cost in this situation. Setting an upstream changes git's settings, and that ends a running watch, which is Claude's continued work on the pull request after `/ship` or `/steward`.

He avoids this by naming the remote and the branch in the command:

```bash
git push origin <branch>
```

If he has already set an upstream and the watch ended, he reviews the change and types the command given in the `Stopped watching` line to start it again.